**Prepaid usage credits when upgrading to Claude Team**

I still have prepaid usage credits on my individual Claude account. Do I forfeit them when I upgrade to Team, so should I use them up first?

You don't forfeit them in an in-place upgrade. When your existing organization is upgraded in place to the Claude Team plan, any prepaid usage credits on the individual account are refunded. In-place is the default whenever the upgrade flow shows the "Keep your personal account separate" checkbox and you leave it unchecked. Apple App Store subscriptions, paused plans and plans in unsupported currencies get a separate Team organization instead, so this in-place refund rule doesn't describe those upgrades.